`cma-dispatcher` is the Deployment for the dispatcher, which manages sandboxes in self-hosted Claude Managed Agents on Kubernetes. It's scaled to zero for an upgrade and starts again when the sandbox chart is upgraded, a step that waits until the server chart upgrade has succeeded:

```bash
helm upgrade cma kubernetes/chart --namespace cma -f cma-values.yaml --wait
```

Repeat the command for every environment, substituting its Helm release name, namespace and sandbox values file. On GKE 1.36.3-gke.1767000 or later with sandboxes on the `v1alpha1` API, follow the steps for your GKE version in place of this command.